**Finding connectors with in-conversation apps on a phone**

On a phone, a Claude user looking for connectors that show their own app in the chat starts from the message box. In Claude for iOS and Android, tapping **+**, then **Connectors**, then the **+** at the top of the page opens the Connectors directory, with **Browse connectors** as an extra tap if a menu appears. Some rows there may be marked **Interactive**. To list nothing but these interactive connectors, the user goes to the sort and filter menu and picks **In-chat UI**.